An admin adding skills for Claude for Microsoft 365 can run out of room before listing 200 of them if the URLs and descriptions are long. The Enterprise Admin Console holds no more than 256 KiB in total, and Claude Desktop settings and permission policies count toward that amount. Trimming skill URLs or descriptions, or deleting skills, frees space. Until then, a save to any setting that goes over the limit fails with "The configuration as a whole: Must be at most 256 KiB as JSON."